Benchmarking a site against a search competitor can start with the keywords both rank for and the terms only the competitor ranks for. It then weighs relative site strength from backlink profiles, referring domains and content depth; average length, topic breadth and publishing frequency; the kinds of sites linking to the competitor; who owns search results page (SERP) features; and technical edges in speed, mobile experience and structured data. This set of comparisons, applied to every competitor, is the Competitor SEO Comparison step of the `/seo-audit` skill in Anthropic's marketing plugin.